How a team reaches Claude Code determines whether its Anthropic agreement on data storage extends to that use. Access through the API with the customer's Commercial organization API key is one covered route. Use on an Enterprise plan is the other. The agreement in question is zero data retention (ZDR), an arrangement Anthropic approves for some customers, in which inputs and outputs go unstored apart from what legal compliance or combating misuse or harm requires. Those two routes are the only ways Claude Code falls under ZDR.